`delete:compliance_user_data` is the scope that allows a Compliance Access Key to delete claude.ai chats, files, and projects through Anthropic's Compliance API. Its counterpart, `read:compliance_user_data`, is the scope for retrieving the same three kinds of content. A Compliance Access Key (prefix `sk-ant-api01-`) is created in claude.ai by a primary owner or organization owner and carries the scopes selected at creation. A call that goes beyond those scopes returns a 403, and on the delete endpoints the message lists the required scopes as `Needed: [...]`.